**Q: To fetch just one workspace with the `anthropic_beta_claude_tag_slack_workspaces` data source, I pass its `slws_` ID as `slack_workspace_id`, correct?**

That is the wrong identifier. In the Anthropic Terraform provider (public beta), `slack_workspace_id` takes Slack's own identifier for the workspace, the value found in the workspace object's `slack.workspace_id`. It does not take the object's `id`, which is the one starting with `slws_`. Slack's identifier starts with `T`, such as `T0123ABCD`.

```hcl
data "anthropic_beta_claude_tag_slack_workspaces" "one" {
  slack_workspace_id = "T0123ABCD"
}
```

With the argument set, the result holds that workspace alone, or nothing when the workspace is not set up in Claude Tag.